The **Enterprise Frontier Safeguards** card in the Claude Console might display **Ineligible** if your organization has a policy requiring Anthropic Human Review. Enterprise Frontier Safeguards, which is in beta, needs Anthropic Human Review off, so that policy can also produce a Human Review error when you save a workspace with customer-owned Amazon S3 storage. The remedy is to ask an admin to change the policy.